**An MCP server removed before its tool had run**

A Claude API response leaves an `mcp_tool_use` block without a result, so that tool is still pending. The application's next request omits the MCP server and is rejected. Any waiting server tool, `web_search` included, must remain defined in the follow-up. The signs are an error ending in `is not available after the last message` or in ``but no `<name>` tool was provided``, with the tool's name in place of `<name>`. Resend the same `tools` array as before, together with the same `mcp_servers` when the tool is an MCP tool.